`mediaTypes` is the option of `RTMSManager.init` that chooses which media Zoom's RTMSManager handles from Realtime Media Streams (RTMS). It is a bitmask, so values are combined with the bitwise OR operator `|`. AUDIO has the value 1 and TRANSCRIPT has the value 8. The quickstart in the Zoom plugin for Claude combines them into 9, which selects audio plus transcript:

```javascript
// Use bitmask: AUDIO(1) | TRANSCRIPT(8) = 9
mediaTypes: RTMSManager.MEDIA.AUDIO | RTMSManager.MEDIA.TRANSCRIPT,
```